**A refused revocation that may still have ended connections**

Not every refused revocation in the Claude Platform OAuth beta leaves things untouched. When a user profile holds more connections than one request can handle, part of them might end, and you end the others individually by `connection_id`. The same error code also covers plain mistakes: credentials in the query string, a badly formed ID, or anything other than exactly one of `token`, `connection_id`, and `user_profile_id`. In all these cases `https://auth.claude.com/v1/oauth/revoke` reports `invalid_request`.